**Can an installed Claude artifact app run programs or delete files?**

*I assumed Team plans ship with every app setting enabled, so an artifact app could already change files on our laptops. Is that right?*

No. The setting that covers this, Full access to the computer, is off by default on both Team and Enterprise plans. Team plans default only Install as app and App permissions to on.

If an admin turns on Full access to the computer in Organization settings > Artifacts, artifacts installed as apps (a beta) can ask to run programs and to read, change, or delete files without asking each time. The setting requires Install as app, the switch that allows installing artifacts in the first place. K-12 organizations can't turn Full access to the computer on, and neither can organizations with HIPAA-ready configurations or a hybrid deployment.